**A dependency update between eval rounds**

A teammate updates a package, the lockfile hash changes, and the next hill-climbing round on a Claude-powered app scores higher. That gain cannot be credited to the round's edit, and a drop could not be blamed on it either. The same holds when the repo commit, local patches or stubs, disabled tools or model id differ from what the baseline ran with. The remedy is to re-baseline. Catching such shifts depends on recording those items with the baseline and re-verifying them before each round runs; together they form the environment fingerprint.